To get xhigh effort for a turn in Claude Code's interactive terminal, a user on Opus 5.5, Sonnet 5.5, Haiku 5.5 or Fable 5.1 through Anthropic's API can type a keyword, and typing it mid-task raises the remainder of the turn in progress. Claude Code 2.1.311 introduced this behavior for `ultrathink`. That version also restricted the keyword's rainbow to places where effort can be raised, so a quoted occurrence or one inside a file path gets no rainbow.